A robotics club's build assistant used to open and comment on GitHub issues. Since a token-saving tweak, it chats helpfully but never touches the repository.

The tweak was this setting on the Claude API's MCP connector, which defers the MCP server's toolset so its definitions aren't loaded up front:

```text
default_config: {defer_loading: true}
```

The setting itself is sound. In Anthropic's measurement on an earlier model, deferring a public GitHub MCP server's toolset lowered the run cost at the same accuracy. The missing piece is the tool search tool, which loads deferred definitions when they are needed. In Anthropic's runs where the toolset was deferred and the request had no tool search tool, not one run called the server's tools.

The developer should keep the setting and add the tool search tool to the same request.